`platformOverrides`, the per-operating-system object on a `managedMcpServers` entry in Claude Desktop on 3P, accepts different settings depending on the entry type. A local (`stdio`) entry can repeat `command`, `args`, `env`, `envHelper` and `envHelperArgs`. A remote or web search entry can repeat `headersHelper` and `headersHelperArgs`, and `headersHelper` should be set in the override only if the entry sets it too.

```json
"platformOverrides": {
  "linux": {
    "command": "/opt/tickets/tickets-mcp",
    "envHelper": "/opt/tickets/env.sh"
  }
}
```